**Glossary: token claims and the settings that read them**

With single sign-on, a self-hosted Claude Managed Agents server accepts tokens from an OpenID Connect (OIDC) identity provider. Each provider is described by an *issuer entry*, a YAML item under `auth.issuers` in the server's settings file. Restart the servers after adding one. Several fields of the entry correspond to a *claim*, which is a named value inside the token.

**`iss`**: The issuer of the token. The entry's `issuer_url`, for example `https://login.example.com/oauth2/default`, has to be equal to it. Google and GitHub Actions use one issuer URL for all their customers, which lets outsiders obtain a token for your audience. Ordinary group mappings such as `cma-admins` or `"eng-*"` aren't safe with those providers.

**`aud`**: The audience. You register the server in the provider as an API with an identifier like `api://cma-server`, and clients ask for tokens for that identifier. The entry's `audiences` list names the values that `aud` may hold.

**`sub`**: The caller's subject. Microsoft Entra ID issues the same person a different `sub` in every client application, so under the default, one person would be recorded as several creators.

**`oid`**: The claim that identifies the person when the provider is Entra ID. Select it with `subject_claim: oid`.

**`repository_owner_id`**: An example of a GitHub Actions claim whose values belong only to your own callers. Name such a claim in `groups_claim`, the field that tells the server which claim to match against the `roles` entries. Google's tokens carry no groups, so for Google the claim to name is `sub`.

**`email`**: A claim not to match on when other organizations share your provider's issuer URL. A personal account can have a company address.